Four parts of a board consent reflect choices particular to each company: the resolution language, the depth of the recitals, the authorisation boilerplate and the signature-block conventions. A draft that ignores the house format on these points needs more correction than it saves, according to the written-consent skill in Anthropic's claude-for-legal repository. The skill ranks a draft made without precedent as the output with its highest ratio of rework to value, and gives this reasoning as the justification for its no-precedent hard stop, the rule that halts drafting when no repository or seed consent exists.